The pitch-deck skill in Anthropic's financial-services repository separates two kinds of PowerPoint placeholder. Instruction boxes have bright colors such as yellow or orange, guidance text like "Insert X here", and white or light text on a colored background; the entire shape is deleted and new content is created with production formatting. Layout placeholders are part of the slide master or layout, use neutral theme colors and read "Click to add text"; the shape is kept and only its text is replaced. When uncertain, the skill says to check whether the shape exists on an empty slide from the same template, since layout placeholders persist and instruction boxes are regular shapes.